Hana, a QA engineer, switched to her team's Claude organization in another terminal, lost the remote link to her Claude Code session, and restarted it. One message later the link was off again, and she suspects the restart never worked.

It did work. After the signed-in claude.ai account or organization changes, running `/remote-control` starts a new Remote Control session under the current account. If sending a message then brings up the "This session belongs to another account" dialog, Remote Control turns off again. The dialog needs an answer in the terminal where the session runs.

Hana goes to that terminal, answers the dialog, and only then runs the command a second time:

```text
/remote-control
```